Matt Pocock's Skills is a plugin in the Claude marketplace, listed at claude.com/marketplace/plugins/mattpocock-skills. Its listing describes it as a collection of 21 composable agent skills that embed real software engineering discipline into an AI-assisted workflow. The areas named in the plugin's summary line include grilling, spec/ticket flows, test-driven development (TDD), code review and domain modelling.